Looking up information about an Anthropic organization is a single Claude Admin API call, but its spelling depends on the SDK. Python code writes `client.beta.organization.retrieve()`. A developer translating that line into Go changes the method name as well as the capitalization, and passes a context. The Go SDK method is `Get`, called on `client.Beta.Organization`:

```go
client.Beta.Organization.Get(ctx)
```